A Claude tool name such as `po_analytics_due_dates_get` or `po_bi_dashboard_get` can be traced to its plugin by the `po_` prefix. The same prefix appears on `po_analytics_financial_overdue_get`, `po_aiocr_analyze` and `po_compliance_activate_worm`, and on the anonymization tools `po_anonymization_pii_detect`, `po_anonymization_redaction_apply` and `po_anonymization_anonymize`. All of these names are displayed on the Claude marketplace page for PaperOffice, a document management plugin.